Whether a human is present decides how a caller gets organization-admin OAuth access to the Anthropic Admin API. With someone at the keyboard, the route is an interactive sign-in followed by an export of the token; because that token expires quickly, the export is repeated after a 401.

```bash
ant auth login --profile admin --scope "org:admin" --base-url https://api.anthropic.com
```

For pipelines and other unattended jobs, interactive login is the wrong tool. Those jobs use workload identity federation, through a federation rule that a human creates in the Claude Console and that grants the `org:admin` scope.